**Building a ranked backlog of history-edit causes**

A team may find truncation, a re-rendered system prompt and trimmed tool results all invalidating `thinking` blocks on Claude Opus 5.5, a model with preserved thinking on the Claude API. To sequence the repairs, the team opens the replay probe's summary for each replayed test conversation and reads two things: the pattern diagnosed at the first break, and how many distinct blocks were dropped. Grouping conversations by pattern and totaling that count gives each cause a measure of lost reasoning, and work proceeds from the highest total down. The field being totaled is `distinct_dropped_blocks`.